**Q: Can I put `max_content_tokens` on both web tools in Claude Managed Agents, so that everything from the web stays under 50,000 tokens?**

No, it is narrower than that in two ways. The setting applies to `web_fetch` only, not `web_search`. It also caps only the fetched text content that enters context, so binary content such as PDFs is not capped.

The value is a positive integer on the `web_fetch` entry in the `configs` array of `agent_toolset_20260401`:

```json
{
  "type": "web_fetch",
  "name": "web_fetch",
  "enabled": true,
  "max_content_tokens": 50000
}
```

If you edit the agent in the Console, set `max_content_tokens` in the agent's **Raw** view. An agent that mostly fetches PDFs will not see those files limited by this number.